**Q: What counts as a subagent when the single-agent-loop-kit skill audits a codebase?**

Anthropic's single-agent-loop-kit uses a functional definition in its audit step: a subagent is anything that has its own system prompt and its own model loop or context, and that another agent or a router calls.

To find them, the skill has Claude look for prompt files and prompt strings along with the code that sends them. It also looks for agent classes, graph nodes, handoff or delegate tools, and the "agents as tools" pattern. Agents exposed to the main agent through MCP are on the search list too, so an agent reached that way is inventoried like any other.